**Worked Example: A Colleague's Business Proposal and the docx Skill**

Suppose a user gives Claude a colleague's business proposal as a .docx file and asks it to look at the comments and revise the wording. The docx skill, shown as an example in Anthropic's guide "How to create Skills" (November 19, 2025), covers this kind of request.

**Matching the request.** The skill's SKILL.md frontmatter holds a name (`docx`), a description and a license ("Proprietary. LICENSE.txt has complete terms"). The description promises document creation, editing and analysis with support for tracked changes, comments, formatting preservation and text extraction. Its triggers for .docx files are creating new documents, modifying or editing content, working with tracked changes, adding comments, or any other document tasks.

**Reading the comments.** The skill's decision tree sends reading tasks to text extraction or raw XML access. Comments need raw XML access, as do complex formatting, document structure, embedded media and metadata. A .docx file is essentially a ZIP archive, which this command unpacks:

```
python ooxml/scripts/unpack.py <office_file> <output_directory>
```

The main contents are in `word/document.xml`, the comments it references in `word/comments.xml`, and images and media in `word/media/`.

**Choosing the editing route.** "Basic OOXML editing" is for simple changes to one's own document, and "Creating a new Word document" is for new ones, so neither fits. The "Redlining workflow" is the recommended default for someone else's document and is required for legal, academic, business, or government documents. It is required here. Tracked changes use `<w:ins>` for insertions and `<w:del>` for deletions.

**The editing tool.** For existing Word documents, the skill names the Document library. This Python library for OOXML manipulation sets up infrastructure automatically, provides manipulation methods and allows direct DOM access in complex scenarios.